**Bringing Cyber Verification Program access to AWS, Google Cloud or Azure**

An organization that uses Claude only through a cloud provider might assume it has no need for an Anthropic account. For the Cyber Verification Program (CVP), it does need one. CVP access on a cloud provider depends on linking every relevant cloud account, whether that is an Azure subscription, a Google Cloud project, or an AWS account. The linking happens in a tool that can't be used without an Anthropic account, and that tool is the Verification Portal.